**Entries per request: a metric to avoid**

Entries per request counts preserved-thinking mismatch entries across Claude API responses. It misleads because a stale `thinking` block, one whose earlier history was edited, fails again on every later request, so the figure only rises with conversation length. Report conversations with a first break and the turn where it happened. When repairing causes, put one cause in each diff and re-measure every time, so that each fix can be attributed and reverted separately.